What goes out in the next request after Java code swaps the parameters mid-loop? Exactly what the code supplied, with nothing added. The beta tool runner in the Claude API's Java SDK normally appends each tool-call turn to the history, but replacing parameters from the loop body cancels that step and drops the message that was just yielded. If the turn should count, the developer has to include the assistant message and a tool result. The method that triggers this behavior is `runner.setNextParams()`, and `runner.params()` returns the parameters currently in effect.

```java
long current = runner.params().maxTokens();
runner.setNextParams(runner.params().toBuilder().maxTokens(current * 2).build());
```